A single post can be sent to one of seven destinations, or cross-posted to several of them, from Claude: Instagram, Facebook Pages, LinkedIn Pages, Threads, TikTok, YouTube and Google Business Profile. The post is drafted first, and each version needs the user's approval before it goes out. In the Windsor.ai for Local Business plugin, the command for this is `/publish-post`.